A slicer, the program that prepares a model for a 3D printer, needs a file to open, and a design made with Claude supplies one through the "Download 3MF" button. The button is clicked after choosing a printer in the Build it view, where "Parts" followed by "View bed" brings up a missing print bed. Once the file is open in the slicer, review the settings and enable supports where the design calls for them. This is the printing workflow of Claude 3D Builds (beta; Pro, Max, and Ultra plans).